A centrally managed CLAUDE.md is an instruction file for Claude Code that can be deployed to developer machines via MDM or config management. Individual settings cannot exclude it. Anthropic describes it as the option for standards that must apply to every repository in an organization, giving security policies and compliance requirements as examples.